**The `priority` annotation in MCP**

`priority` is an optional annotation (a hint to clients) in the Model Context Protocol (MCP), specification version 2026-07-28, that indicates how important a resource is. It is a number from 0.0 to 1.0. A value of 1 means "most important", which makes the resource effectively required. A value of 0 means "least important", which makes it entirely optional.

```json
{
  "annotations": {
    "priority": 0.8
  }
}
```

Clients can use the number to prioritize which resources they include in context.